**Q: One of our end customers asked about their Zoom trial, and all I have is their Zoom account number, not any trial ID. Can I still look it up through the Commerce API?**

You can. In the Zoom Commerce API, `GET /commerce/trials/{trialReferenceId}` (operation ID `getTrialDetails`) gets trial details for an end customer by either their Zoom account number or the trial ID. The path template is:

```
GET https://api.zoom.us/v2/commerce/trials/{trialReferenceId}
```

The Commerce reference `commerce.md`, part of the partner-built Zoom plugin in Anthropic's knowledge-work-plugins repository, summarizes the operation as "Get trial details for an end customer by their Zoom account number or the trial ID". Scopes are set per operation, so check the exact ones on the Zoom API Hub page for `getTrialDetails` first.